**Leaving the scoping decision with the user**

"I've scoped every total to August" describes a decision that the user did not make. To prevent it, a partial overlap between source windows is spelled out in dates and followed by two named options, no more and no fewer: narrow the join to the overlapping period, or wait for the next export and re-run. After the user picks, each total carries a label saying which window it is scoped to. The rule belongs to data-consolidate, the data-joining skill in the Claude for Manufacturing plugin.